# Decision Guide: Choices When Tuning a Skill's Triggering

Several decisions come up when Claude optimizes a skill's description with the skill-creator skill from Anthropic's claude-plugins-official repository. The answers below are skill-creator's own guidance, which it states for Claude without naming a model version.

**Which text should be changed to affect triggering?** The description. Skills show up in Claude's `available_skills` list by name and description, and Claude bases its decision to consult a skill on that description.

**Is a very simple prompt worth including as a test query?** No. Something like "read file X" is a poor test case, because it won't trigger skills whatever the quality of the description. Choose queries substantive enough that consulting a skill would actually benefit Claude.

**What belongs among the prompts that should trigger the skill?** Aim for coverage. Mix formal and casual wordings of the same intent. Add requests from users who clearly need the skill but never name it or its file type. Include some uncommon use cases, along with cases in which another skill competes but this one should win.

**Which model should the optimization script test against?** The `--model` argument of `scripts.run_loop` takes the ID of the model powering the current session, found in Claude's system prompt. Using it makes the triggering test match what the user actually experiences.

**Which candidate description wins?** The script makes this choice. It splits the queries into a train portion and a held-out test portion, and the `best_description` in its returned JSON is picked by test score rather than train score to avoid overfitting. An HTML report, opened in the browser when the run is done, shows the results for each iteration.